**Post-incident review: a spreadsheet disappeared with its Claude Managed Agents session**

*What happened.* An analyst ran a session in Claude Managed Agents (beta) that turned an uploaded sales export into a summary spreadsheet. A week later an engineer tidied the session list and deleted the session. The analyst then asked for the spreadsheet and for the record of how the agent had built it. Both were gone, while the uploaded export was still there.

*Why.* Deletion removes a session's history and the files that the session produced. It leaves three things in place: files you uploaded, memory stores, and vaults. Each of those needs its own deletion. The engineer had expected the opposite split, with outputs surviving and inputs going away.

*An option that was not used.* Archiving a session keeps its history, and that history stays until the session is deleted. Had the session been archived, the record of the agent's work would still have been available.

*A separate clock.* Sandbox state is kept for 30 days, measured from when the sandbox is created. The team noted that this period starts at creation, not at the session's last activity.

*Changes adopted.*

1. Before any deletion, copy the session's events to the team's logs with the events API.
2. Download the produced files that someone wants, also before deletion.
3. Skip sessions whose status is `running`, since those cannot be deleted.
4. Continue to delete sessions that are no longer needed.
5. Track uploads, memory stores, and vaults on their own cleanup list.